A travel-itinerary startup has an agent that runs scripts in a hosted Linux container to merge flight and hotel data. The lead developer sees the setup labeled beta and wonders whether moving from `claude-opus-5-6` to an older model such as `claude-sonnet-4-6` would give the team a version without that label.

Changing models makes no difference. The hosted container is a cloud sandbox in Claude Managed Agents, configured through an environment with `type: cloud`, and cloud sandboxes are in beta on every model that supports them. That covers `claude-opus-5-6`, `claude-sonnet-4-6`, `claude-haiku-4-5-20251001` and the other supported models alike.

The team can therefore choose a model for the itinerary task itself, since none of them lifts the beta status. Whichever model the agent uses, the feature requires the beta header `managed-agents-2026-04-01`.